The `evals/` directory is where a commerce agent project keeps its eval material under `/author-commerce-evals`, a command of the commerce-builder plugin for Claude Code in the GitHub repository anthropics/commerce-agents. It holds three things: the eval cases, the recordings of live runs, and the baseline of known failures that CI compares against. The directory is created by the commerce-builder scaffold.